**Q: Where does `claude plugin init` get my name and email, and how do I redo a scaffold I already made?**

When Claude Code scaffolds a plugin, the author details come from your Git configuration unless you override them. `--author <name>` defaults to `git config user.name`, and `--author-email <email>` defaults to `git config user.email`. The manifest description is set with `--description <text>`.

To redo a scaffold, add `-f` or `--force`, which overwrites an existing `.claude-plugin/` at the target under `~/.claude/skills/<name>/`. Without it, the command exits `1` and writes nothing when a scaffold is already there.

```bash
claude plugin init my-helper \
  --description "Formatting helpers" \
  --author "Sam Lee" \
  --author-email sam@example.com \
  --force
```